Where the settings live decides how a Java program should create its Claude API client. If all of them sit outside the code, in system properties or environment variables, the Anthropic Java SDK call is `AnthropicOkHttpClient.fromEnv()`. If the program passes the API key itself, it uses `AnthropicOkHttpClient.builder().apiKey(...).build()`. When some settings are external and the key is given in code, the builder takes both steps:

```java
AnthropicClient client = AnthropicOkHttpClient.builder()
    .fromEnv()
    .apiKey("my-anthropic-api-key")
    .build();
```

All three routes end in an `AnthropicClient`.